After writing a few simple email automations in Anthropic's email-agent demo, a hobbyist programmer named Ines wants the complete type definitions and fuller guidance on handling failures.

The demo's listener-creator skill, which guides Claude in creating listeners (TypeScript files that react to email events), points to one document for this. It refers to `LISTENERS_SPEC.md` in the project root as the full listener specification, with complete details on:

- all event types
- complete type definitions
- the ListenersManager implementation
- advanced examples
- error handling patterns

On errors, the skill's own best practices say to wrap context method calls in try-catch when appropriate, and the specification is where it directs readers for error handling patterns. Ines opens `LISTENERS_SPEC.md` at the project root for both the types and those patterns.